Two questions can come up when a member on a usage-based Claude Enterprise seat checks personal usage: does viewing it alter anything, and can anyone else see it? Viewing changes nothing about limits, plan, or billing. As for visibility, admins in the organization may see that person's usage through analytics and spend reports. Both answers apply to the member's view at Settings > Usage in Claude on the web or Claude Desktop.